When a prior authorization request lists several diagnosis codes, checking their validity takes one call, while retrieving their details takes one call per code. This is the pattern set for Claude in the Prior Authorization Review skill from Anthropic's anthropics/healthcare repository, in its Intake & Assessment subskill. All ICD-10 codes go together into `icd10_validate(codes=[...])`, and making multiple validation calls is listed as a mistake. Each code is then passed separately to `icd10_get_details(code=...)`, since that tool takes a single code and not an array.